Aisha runs a security check on a nonprofit's website code and is tired of the agent halting whenever it wants to open or search a file. The check is an Agent Skill, a `SKILL.md` file, run through the Claude Agent SDK. Three options together let Claude inspect files uninterrupted: the setting sources load skills from the filesystem, `skills` set to `"all"` lets Claude invoke every discovered skill, and the tool list pre-approves `Read`, `Grep` and `Glob`. In Python:

```python
options = ClaudeAgentOptions(
    setting_sources=["user", "project"],
    skills="all",
    allowed_tools=["Read", "Grep", "Glob"],
)
```

In TypeScript, the `options` object passed to `query()` is:

```typescript
const options = {
  settingSources: ["user", "project"],
  skills: "all",
  allowedTools: ["Read", "Grep", "Glob"]
};
```

The list does not restrict other tools, and Claude Code ignores it if managed settings contain `allowManagedPermissionRulesOnly`.